**`Disabled` at session start**

When the **Auto mode server** row in Claude Code's `/status` reads `Disabled` as soon as a session starts, Claude Code is sending its requests without auto mode's server-side checks. For the session under test behind an LLM gateway, remove `CLAUDE_CODE_AUTO_MODE_SERVER=0` from settings files and from the shell. If the gateway accepts beta features, also remove `CLAUDE_CODE_DISABLE_EXPERIMENTAL_BETAS=1`, the setting that stops Claude Code from sending pre-release capabilities. Restart Claude Code after the change and read the row again.